**`sandbox.network.socksProxyPort` in Claude Code**

`sandbox.network.socksProxyPort` tells the Claude Code sandbox to use your own SOCKS5 proxy instead of the one Claude Code runs. Its value is a number, a local TCP port. By default it is unset, and Claude Code starts its own proxy for SOCKS traffic. With the key set, your proxy is responsible for filtering, and Claude Code stops applying its domain lists and network prompts to what is sent there.

```json
{
  "sandbox": {
    "network": {
      "socksProxyPort": 8081
    }
  }
}
```